An agency that writes app-store descriptions passes its Claude costs on to clients per item. One client's bulk job came back with a mix of outcomes, and the developer has to decide which items belong on the invoice.

In the Message Batches API, every Messages request in a batch has a result once batch processing has ended, and that result has one of four types. `succeeded` means the request worked, and it includes the message result. `errored` means an error prevented a message from being created. `canceled` means the user canceled the batch before the request could be sent to the model. `expired` means the batch reached its 24-hour expiration before the request could be sent.

The last three types are not billed, so the agency has no API charge to pass on for them. The invoice logic can keep `succeeded` items and set the rest aside.